**Q: The self-hosted Agent Proxy lives in our network, so nothing about our Claude Code sessions' requests goes to Anthropic, correct?**

Not correct. The self-hosted Agent Proxy (public beta) does run in your network, and it forwards allowed requests to their hosts from there, but some data from your sessions' requests still reaches Anthropic.

One example is built into how the proxy decides. Before forwarding a request, it sends Anthropic a check that describes the request, and Anthropic answers what the proxy should do with it. The proxy also forwards sessions' Anthropic API calls to Anthropic. Connections to the Anthropic API and GitHub traffic with Anthropic-managed git skip some steps of the normal request path.